Last week a developer finished the first test set for a birdwatching app in which Claude identifies species from hikers' written descriptions. The first run got many cases wrong, and nobody has tuned anything yet. She wonders whether to chase accuracy, speed or spend.

In the `/claude-api hillclimb` workflow, which repeatedly changes a Claude app and re-scores it against a fixed eval, the opening decision is the goal. Raising the headline metric, meaning the eval's main quality score, is the recommended choice when two conditions hold: the eval is new, and the score has obvious room to grow. Both hold here, so she picks raising identification accuracy. The other goals remain available for different situations: cutting cost, cutting latency, or moving to another model. With accuracy as the target, the other recorded metrics must simply not regress outside noise.